At 9:10 PM a film festival's developer lowered the spending cap on the agent that summarizes submissions, from $20 to $8. The job that began at 9:00 went past $8 anyway.

That is how budgets work for scheduled deployments in Claude Managed Agents (beta, `managed-agents-2026-04-01`). A scheduled deployment creates a session each time its cron schedule fires, and its `budget` cap is copied onto that session at fire time. The 9:00 session holds its own copy of the $20 cap and behaves like any budgeted session. An edit to the deployment applies from the next fired session onward:

```json
{"budget": {"type": "limit", "max_list_cost": {"amount": "800", "currency": "USD"}}}
```

The `amount` is a string in cents, so `"800"` is $8. Changing the cap on the job already in progress takes a separate step, an update to that running session itself.